**Q: An older blog post told me `voiceEnabled` is how you dictate to Claude Code. A coworker says it's `voice`. Who's right?**

Both keys exist, and both turn on voice dictation in Claude Code. `voiceEnabled` is the older single-key form for switching dictation on. `voice` turns dictation on and also lets you pick between hold mode and tap mode, so it is the key to use if you care about choosing the mode.

Either one can be placed in any settings file. That includes your user file at `~/.claude/settings.json`, the project file `.claude/settings.json`, the local file `.claude/settings.local.json`, and managed settings that an organization deploys.